**Q: Made-up dates, made-up codes, outside medical knowledge creeping in: are these separate problems, or one problem underneath?**

The `failure-modes.md` file of Anthropic's clinical-note-extract skill, in the anthropics/healthcare repository, treats them as sharing a root cause. Failures 2, 3 and 4 in its catalog are required-field fabrication, fabricated terminology codes and parametric-knowledge leakage (the model applying its own clinical knowledge instead of only reading the note). In all three, the file says, the model prefers a confident answer over an honest null. The guard is the same each time: make `null` the default, and make any positive value carry proof. That proof is a span, meaning the verbatim text from the note, or a validated code.